An Agent Skill's evaluation suite comes from the Skill's author and should hold 3–5 representative queries. Those queries need to cover three categories: cases where the Skill should trigger, cases where it should not trigger, and ambiguous edge cases. An enterprise should also require that testing span the Claude models it uses (Haiku, Sonnet, Opus), because the effectiveness of a Skill, a packaged set of workflow instructions, varies by model.